**Image sizing in the computer toolset**

The computer toolset, `BetaAbstractComputerToolset20260801` (beta, Python and TypeScript SDKs), neither reads nor resizes the images your driver returns for Claude's computer use tool. Scaling each `screenshot` and `zoom` image is therefore the driver's job. If an image exceeds the model's limits, the Claude API rejects it and the run ends. Long runs add a second constraint: a single request can accumulate more than 20 images, and past that count the API applies a stricter limit to each one.